**Stopping a connector's app for your own account on web or desktop**

To stop an interactive connector from displaying its service's app in your own Claude conversations, you can shut off all of its interactive tools at once or just one of them. In the Claude desktop app or claude.ai on the web, start at https://claude.ai/customize/connectors/yours and pick the connector from your list. Look in its **Tool permissions** for the group named **Interactive tools**. Choosing **Blocked** there works at either level, for the group or for an individual tool. The connector's other tools stay usable, though a request that once opened the app may get no answer.